**Timeline of one streamed turn on a message thread**

Follow a single streamed continue request on a message thread. Threads are a Claude Messages API beta (header `message-threads-2026-08-12`) that holds the conversation on the server, so each turn sends new messages plus the previous response `id`.

**`message_start` arrives.** The new response `id` is in this event. Record it, but don't use it yet.

**Content is streaming.** A continue request that names this `id` now can come back as a 404, since a response that is still generating is one cause of `thread_not_found`.

**`message_stop` arrives.** The `id` is now the one to continue from. A finished response isn't always stored, though. The API serves but doesn't keep a response that ends in a tool call cut off by `max_tokens`, or one written by a fallback model. The thread can also expire before your next turn.

**The connection drops before `message_stop`.** Send the identical continue request again. The server may still have been generating, or may already have saved the response, so the retry can fail with `thread_continue_in_flight` or `thread_already_continued`. On either code, replay your exact copy of the full conversation in a new create request, which is safe. If the request used a strict tool or a JSON output format, don't continue after a dropped stream; start a new thread. The SDK thread helper doesn't retry the continue request after a dropped stream.

**The next turn returns 404.** Read `error.details.error_code` before doing anything else. The value `thread_not_found` means that the API can't continue the thread, and the response gives no reason. Requesting a model that doesn't exist also produces a 404, so the status alone doesn't justify a replay.